**Creating an Admin API key for Claude Desktop config. Which scopes? I don't see anything about desktop in the list.**

Two scopes apply to the Claude Desktop configuration from the Enterprise Admin Console. `read:desktop_config` lets the key read the configuration, and `write:desktop_config` lets it replace the configuration. When neither shows up under **Organization settings > API > Create key**, check which organization you are in: as Primary Owner, you need to switch at claude.ai to the organization of your Claude Desktop deployment before creating the key. A request made with a key that lacks the needed scope returns `403`, and the message lists the scopes the key has along with the one required. A key created in a different organization gets `404`.